An IT administrator at a logistics company pushed new Claude Code settings last week and suspects that some laptops never picked them up. She has been messaging developers one at a time to ask what their machines loaded.

Claude Code can give her gateway a signal instead. From v2.1.327, Claude Code can send a request header named `x-claude-code-managed-settings-checksum`. Its value is a `sha256:` hash of the managed settings that the session loaded, managed settings being the configuration an administrator distributes. She can use that header at the gateway to find the machines whose settings are out of date.

Two cautions apply. The hash deserves the same sensitive handling as the `managed_settings.resolved_sha256` attribute. It is also not a security control, so she shouldn't rely on it as one. Clients older than v2.1.327 don't meet the version requirement for this header.